A product manager, Tunde, prototypes all kinds of screens through the Claude API: a blog one day, an admin table the next. They all come out plain, and he is unsure whether to write separate instructions for fonts, colors and animation or one block for everything.

For mixed, general work, the Claude Cookbook guide "Prompting for frontend aesthetics" (October 21, 2025) treats its full aesthetics prompt as the baseline. That prompt is a block in `<frontend_aesthetics>` tags that covers typography, color and theme, motion, and backgrounds, and it lists defaults to avoid. Tunde can append it to his system prompt or to a CLAUDE.md file. The guide's Python notebook uses it with `claude-sonnet-5-5`.

When he later needs tighter control, he should switch to an isolated prompt, a smaller block that addresses one dimension such as typography or fixes one theme.